A plain `AnthropicException`, the base exception type of the Anthropic C# SDK, is thrown directly for client-side configuration problems and comes with an actionable message. The examples in the CLAUDE.md file of anthropics/anthropic-sdk-csharp are a platform client that can't resolve a region, a workspace or credentials. Where a family of failures deserves its own type, the SDK uses a feature-specific subclass instead, such as `WorkloadIdentityException`.